An eval in `/eval-builder`, a public beta command in Claude Code, runs `/code-review` on every pull request in your test set of past pull requests and checks whether it reports the bugs you already know about. Claude offers the run, and it begins once you approve it. By default, `/code-review` reviews each pull request three times at `high` effort.